# Comparison: `as-tool` and `keep` subagents in the single-agent-loop-kit

Anthropic's single-agent-loop-kit, a reference implementation on GitHub, helps move a router-plus-subagents system toward one agent loop. Some subagents retain their own context, and step 4 of the kit's skill, "Keep a subagent, called as a tool", treats two kinds differently.

| | Verdict `as-tool` | Verdict `keep` |
|---|---|---|
| How it is reached | The main agent calls it like any other tool | Full handoff |
| What step 4 does | Replaces the handoff with a tool | Leaves the subagent alone |
| What comes back | A structured result | Control, plus an account of what happened |

**The tool route.** This covers `as-tool` rows and also any subagent that lost its fold comparison, where folding means turning a subagent into a skill and tools inside the main agent. The main agent stays in charge of the conversation. No rewrite of the subagent is needed, which is why the kit calls this a safe early step.

Every subagent on this route answers in the shape set by `templates/subagent_response.schema.json`: its conclusion, the data behind it, the actions it took, and its confidence or caveats. UI events use a separate channel and stay out of that object.

The subagent is also told that another agent is calling it and that it never speaks to the user. One shared file can supply that text at call time. Lines in its prompt that give it a persona, greetings or a way of addressing the user are removed, since they contradict this and can end up inside the conclusion. Everything else stays as the owner wrote it.

**The handoff route.** For a `keep` row, the one requirement concerns the return: the main agent must be told what happened when control comes back, so the rest of the conversation has that context.